**Q: I'm fairly new to browser automation. My understanding is that when a script runs through the `javascript_exec` action in the Claude API's beta browser toolset, it can actually see the page it's on, including the variables the page defined. Have I got that right?**

You have. JavaScript sent through `javascript_exec` executes in the page context, and the beta Messages reference names three things the code has access to: the DOM (the page's document structure), the `window` object, and page variables. A script can therefore refer to a variable that belongs to the page or work with the page's elements. What comes back is the value of the last expression in the script, so the code is written as an expression and does not use `return`.